**Moving command-line developers off Claude Enterprise**

Developers who use the Claude Code CLI have one deadline of their own when their organization leaves Claude Enterprise for a cloud provider such as Amazon Bedrock: cloud sessions need to be pulled down ahead of the cutoff date. The admin's side is to point the CLI at the new provider, pin the models, set model limits, and define `allowedProviders`. Because server-managed settings stop applying once inference runs on a cloud provider, these go out through a file, a macOS profile, or the Windows registry as Claude Code managed settings.